**The `mid-conversation-system-clear-at-2026-08-21` beta header**

`mid-conversation-system-clear-at-2026-08-21` enables the `clear_at` field, which scopes a `role: "system"` message to one turn in the Claude Messages API. It is normally sent in the `anthropic-beta` header:

```text
anthropic-beta: mid-conversation-system-clear-at-2026-08-21
```

The InvokeModel API on Amazon Bedrock (`bedrock-runtime`) takes it in the request body's `anthropic_beta` array instead:

```json
{ "anthropic_beta": ["mid-conversation-system-clear-at-2026-08-21"] }
```

If the value is missing, a request that uses `clear_at` fails with an error like `messages.3.clear_at: Extra inputs are not permitted`.